**A successful request that lost its earlier reasoning**

A request can succeed even though the model answering it never saw the conversation's previous thinking. This occurs when a conversation leaves Claude Fable 5.2 for a model unable to read its thinking blocks, whether through routing logic, a retry in the client or a fallback after a classifier refusal. The API removes those blocks and doesn't charge for their input tokens, but that first turn may be slower and more costly. Claude Fable 5.1 is one such destination: it can't read Claude Fable 5.2's thinking blocks.